**PDFs aren't images, so they can't affect Claude's many-image rule. Correct? We run on Google Cloud.**

That depends on which offering you use. On Claude Models on Google Cloud (Google managed), and also on Amazon Bedrock, document blocks such as PDFs are added to the `image` blocks when the 20-image threshold is checked. Fifteen photos plus six PDFs make 21 there, which is over the line.

Past that threshold, a per-image dimension limit stricter than the normal 8000x8000 px applies to every image in the request, and an image above it is rejected with an `invalid_request_error`. Count documents and images together and stay at 20 or fewer, or resize the images so that neither dimension exceeds 3,000 px.